**I'm putting together a recommendation feature, and a colleague told me the Pinecone plugin for Claude Code is only meant for RAG projects. Is that right?**

No, the intended audience is wider than that. The Pinecone plugin's listing in the Claude marketplace says it is aimed at developers building semantic search, RAG applications and recommendation systems, so a recommendation feature is one of the named use cases. RAG applications are only one of the kinds of project on that list. The listing presents the same toolkit for all of them: the plugin connects Claude Code to the Pinecone vector database so that a developer can manage vector indexes and query the data stored in them.